Traffic to the customer's bucket originates in Anthropic's own regions, for reads as well as writes. Network transfer is billed to the customer by its cloud provider, so that arrangement can change what the customer pays. The cloud account and a supported region, whether for Google Cloud Storage or Amazon S3, should be settled before any setup starts for Enterprise Frontier Safeguards (EFS), the Claude Platform beta that uses the bucket.